Agent Skills, the modular packages of instructions, metadata and optional resources that extend Claude, are not eligible for zero data retention (ZDR). Skill data is instead retained according to standard policy. The feature has stable status, but that is a separate matter from retention: its ZDR eligibility is listed as `not-eligible`.